The `daily-production-report` skill in the Claude for Manufacturing plugin pairs each significant exception in the morning production report with one proposed move. That move is a specific reschedule or changeover, and its consequences are traced. The skill never produces a re-optimised day. The move is also only a draft: the skill writes it into the report and does not apply it.